Broader AI fluency was where David-Alexandre Jost said he wanted to take the Epilepsy Foundation next. The plan he outlined to Anthropic involved courses available for nonprofits, along with teaching core and development teams to build up context in Projects and share it, so that people collaborate and do not each begin from nothing. Governance on the IT side was already in place, by his account. These plans grew out of what Jost called a trial of organization-wide fit, the Foundation's internal rollout of Claude.